A Claude API ramp limit caps the growth of an organization's token usage on a model, and two values shape it. The step is how far usage can go above the recent per-minute peak each minute, and the starting amount is the floor that the limit never drops below. Both values vary by model and can change. The error message for a ramp limit usually states three figures: the current ramp limit, the step and the rate limit.